The `jwks` object in a Claude API federation issuer describes how the issuer's signing keys are obtained. In the example response of the beta Create Federation Issuer endpoint (`POST /v1/organizations/federation_issuers`), it has `type` `discovery` and two more fields, shown here with placeholder values:

```json
{
  "jwks": {
    "type": "discovery",
    "ca_cert_pem": "ca_cert_pem",
    "discovery_base": "discovery_base"
  }
}
```

When `discovery_base` is not set in discovery mode, the issuer URL must be publicly reachable over HTTPS so that Anthropic can fetch the discovery document.